**`computer-use-demo` or a build of your own**

`computer-use-demo`, a directory in the `anthropics/claude-quickstarts` repository on GitHub, includes every component needed for Claude to use a computer and is intended as a starting point. Using it is optional. A developer who builds a custom environment instead supplies:

1. A virtualized or containerized environment suited to computer use.
2. Implementations of the computer use tool's actions.
3. An agent loop that talks to the Claude API and runs the `tool_use` results with those implementations.
4. An API or UI through which user input starts the loop.